**Inspecting a Managed Agents session from the terminal**

To see a session's events without writing a program, set `SESSION_ID` and `ANTHROPIC_API_KEY` in the shell and run one curl command against `api.anthropic.com`:

```bash
curl https://api.anthropic.com/v1/sessions/$SESSION_ID/events \
    -H 'anthropic-version: 2026-10-21' \
    -H 'anthropic-beta: managed-agents-2026-04-01' \
    -H "Authorization: Bearer $ANTHROPIC_API_KEY"
```

No event-type filter appears in the command, so events of all types come back. The operation being called is List Events, a beta endpoint of Claude Managed Agents, here in its Claude API form.